**First time doing this. Do I have to chat with Claude and dig through my logs to find out whether our Inference hooks setup works end to end?**

There's a more direct check. Once your AI security server (the HTTPS service that returns allow or deny verdicts) is up at a public `https://` URL, ask your administrator to set that URL as the Inference hooks endpoint and run **Test connection**. The result reports the verdict that your server sent back. For a starter server that answers `{"action": "allow"}` to everything, you'll see that allow verdict, which confirms a first round trip.

A starter like that also accepts unsigned requests, so add signature verification before enforcing. Inference hooks require a Claude Enterprise organization.